# A SCIM directory shared with an Enterprise Admin Console organization

A SCIM directory can be shared between a Claude Enterprise organization and the Enterprise Admin Console organization that manages Claude Desktop on 3P (Claude Desktop on a third-party provider). With SCIM, removing users from the identity provider (IdP) app removes them from Claude Enterprise automatically. When the directory is shared, admins should first check how that removal affects the console organization.